A company that builds a research assistant for consulting firms has several Anthropic organizations left over from different projects. A developer is writing the script that registers each customer and produces a link for applying to Anthropic for zero data retention (ZDR), and she has to choose which organization the script runs under.

Claude Platform sets three conditions for the organization that creates user profiles and enrollment links for end customers (the vendor's customers):

- It's on the Claude API.
- It's set to **Customer use** in the Verification Portal.
- It's without HIPAA readiness.

Usually this is the organization that serves end customers, so she should check that one against the list first. If none of the company's organizations meets all three conditions, the vendor asks its account team.